Kapture is a browser automation tool that lets AI assistants like Claude control web browsers through a Chrome DevTools extension. According to its Claude marketplace listing, it serves as a bridge between Model Context Protocol (MCP) clients and browser automation. Four kinds of work become possible across that bridge: navigating pages, interacting with elements, capturing screenshots and extracting information from websites.